Tool search, programmatic tool calling, prompt caching and context editing are Claude Platform's four approaches to tool context bloat. Tool search cuts the tool definitions loaded upfront. Programmatic tool calling cuts `tool_result` roundtrips. Prompt caching lowers the token cost of tool definitions that repeat across requests. Context editing clears old `tool_result` blocks (the output that tools returned) from history. Because each one addresses a different source of context pressure, the choice depends on where an agent's tokens are going.